A Claude Enterprise organization that filters by API key in the beta Usage and Cost Analytics API gets no matches, since `api_key_id` belongs to Claude Console organizations only. The mirror case is a Console organization filtering on `slack_channel_id`, an Enterprise-only dimension. Both types can rely on `model` and `actor`. An empty match is the usual outcome, but unsupported use of chat and session tags, project tags, `claude_project_id`, `organization_id`, or `rbac_group_id` produces an error.